**A tiny limit that suited a prefill no longer fits**

With Claude Opus 4.5 and a prefill (an `assistant` message placed last in `messages`), a single token was enough room for a multiple-choice letter. Carrying that limit over to Claude Fable 5.2 is a mistake, because this model always uses thinking and its thinking tokens draw on the same allowance as the answer. The same holds for any Claude model with thinking always on or on by default. The Messages API parameter to raise, until the complete response fits, is `max_tokens`.